**Are ZDR and HIPAA basically one checkbox for Claude's browser use tool? If it has one, I assume it has the other.**

They are two separate statuses, and the browser use tool has a different answer for each. The tool, which lets Claude navigate and act on webpages in a browser that your application runs, is eligible for zero data retention (ZDR), with restrictions that apply to Covered Models. For HIPAA its status is "Not eligible": it isn't covered under HIPAA readiness. A ZDR arrangement therefore tells you nothing about HIPAA coverage for this tool. Both statuses apply to `/v1/messages` requests with the `browser` toolset, and such requests are not blocked for lacking HIPAA coverage.